Every dinner rush, a food delivery app receives a flood of short messages such as "Where is my order?" and "I want my money back." The developer needs each one labeled quickly and cheaply so that it reaches the right team.

Claude Haiku 5.5, with the model ID `claude-haiku-5-5`, suits this kind of ticket routing. Among current Claude models it is the quickest and the most cost-effective. Set to `low` effort, Claude Haiku 5.5 handles simple requests that arrive in high volume, and classification is one of them.

In the Anthropic Python SDK, effort goes in `output_config`:

```python
import anthropic

client = anthropic.Anthropic()

message = client.messages.create(
    model="claude-haiku-5-5",
    max_tokens=2048,
    output_config={"effort": "low"},
    messages=[{"role": "user", "content": classification_prompt}],
    stream=False,
)
```

Here `classification_prompt` is a string holding the customer's message and the instructions for labeling it.